**Which kinds of Claude requests never get a credit token when refused?**

*I'd like to skip my redemption code path up front where it can't apply.*

With fallback credit (beta), `stop_details.fallback_credit_token` and `fallback_has_prefill_claim` both come back `null` in these cases:

- The request is part of a batch.
- The model doesn't support fallback credit.
- The refusal comes after a tool call that didn't match your schema.
- The request turns on `resumption`. Here you resume on another model instead of redeeming a token.

Avoiding all four doesn't guarantee a token. The request must also have read from the cache or produced output that another model can continue, and some refusal categories add conditions. Check the field for `null` before you retry with it.